**Q: If I remember right, Zoom Commerce uses the plural `/commerce/accounts` for reading accounts. True?**

Yes. In the Account Management tag of the Zoom Commerce API, as inventoried by the partner-built Zoom plugin in anthropics/knowledge-work-plugins, both read operations use the plural path. `GET /commerce/accounts` (operation ID `getAllAccounts`) gets the list of all accounts associated with a Zoom Partner/Sub-Reseller, by account type. `GET /commerce/accounts/{accountKey}` (operation ID `getAccountDetails`) gets the account details for a Zoom Partner, Subreseller or End Customer. The two POST operations in the same tag, `createAccount` and `addAccountContact`, use the singular `/commerce/account` instead.